A fundraiser who wants Claude to research named major-gift prospects, run wealth screening or work with a bulk donor export checks with the policy owner beforehand under Claude Academy's example nonprofit AI use policy. So does anyone handling hiring screens, performance write-ups, investigations or other HR and personnel matters. The same step applies to drafting a filing or formal response for a regulator, auditor or attorney, and to linking Claude through a connector to a new CRM, case management or finance system of record. These uses join client-identifying information in the policy's "Ask first" tier.